**From first-pass findings to a checked answer**

Picture a code audit split across parallel Claude agents, each reporting what it found. In Anthropic's Python orchestration mode example, those reports do not reach the main agent alone. After every first-wave worker is done, another round of agents runs through the identical subagent code and tries to disprove each report. The main agent, called the orchestrator, gets the report and the outcome of the challenge side by side and judges them as a pair. That outcome is called the verdict, and the round producing it is the verification wave of `run_workflow`.